**`pollingClient.submitPollAnswer`**

`submitPollAnswer` is the Zoom Meeting Web SDK method a webinar attendee uses to submit a poll answer, according to the Meeting SDK webinars reference in the partner-built Zoom plugin (anthropics/knowledge-work-plugins). It is called with `await` on the polling client returned by `client.getPollingClient()`. The first argument is `pollId`. The second is an array of objects, each pairing a `questionId` with an `answerIds` array. The values `'q1'` and `'a1'` below are example IDs.

```javascript
const pollingClient = client.getPollingClient();

await pollingClient.submitPollAnswer(pollId, [
  { questionId: 'q1', answerIds: ['a1'] }
]);
```